**Suppose I pick a later GPL version for some code I received. Does that put new duties on the people who wrote it?**

It does not. Section 14 of the GNU General Public License v3.0 (GPLv3) acknowledges that later license versions may give you additional or different permissions. It then limits the effect on the original side: "no additional obligations are imposed on any author or copyright holder as a result of your choosing to follow a later version." Your permissions as a licensee may change with the version you follow, while authors and copyright holders take on nothing extra because of your choice. The anthropics/skills repository reproduces this wording in THIRD_PARTY_NOTICES.md, as part of the GPLv3 text for FFmpeg 7.0.2.